A contractor building a quoting tool for a roofing company wants to read Claude throughput ceilings from a script. She has an individual Claude Console account, and her client mentions a claude.ai Team plan. Neither gives her an Admin API key.

The Rate Limits API is part of the Admin API, so the Admin API's access rules apply:

- Organizations on the claude.ai Team plan can't use the Admin API.
- An individual Claude Console account can't create an Admin API key. It must first set up an organization on the Organization settings page (`platform.claude.com/settings/organization`) in the Claude Console.
- A company that already has a Claude Console organization can use the Admin API with that organization.

If the roofing company has a Console organization, the contractor works with it. Otherwise, she sets up an organization from her own account and then creates the key.